Last month Chloe added her company's design-system repository to a Claude project. Her team has since merged a large refactor, and Claude's answers still describe component files the old way.

Content that Claude's GitHub integration added to a project can be refreshed on demand. In the project knowledge, Chloe finds the repository and selects **Sync now**, which fetches the latest changes. Two moments especially call for it: right before starting a new analysis, and after major changes to the repository, such as her team's refactor. She doesn't have to remove and re-add the repository. She selects **Sync now** and then asks Claude about the refactored components.